**Responding to an MCP server's mid-task question without a dialog**

When an MCP server asks for user input partway through a task, Claude Code normally opens an interactive dialog. A script can take over that decision and send the server an answer, a decline, or a cancellation, in which case the user never sees the dialog. The script does so by printing a `hookSpecificOutput` object that holds an `action` and finishing with exit code 0. It may also stay out of the way and let the dialog appear. The Claude Code hook event for this job is `Elicitation`.